**Q: I know JSON Schema well. Which keywords does Anthropic's calendar tool example for Claude put to use? I'd like a reference point beyond `"type": "string"`.**

A tool's `input_schema` on the Claude API is a JSON Schema object, and the `create_calendar_event` example covers several realistic shapes. Timestamps are strings with `"format": "date-time"`, and addresses are strings with `"format": "email"`. A list is `"type": "array"` with `items`. A sub-structure is a nested `"type": "object"` with its own `properties`. A fixed set of choices is an `enum`, and a number with a lower bound is `"type": "integer"` with `"minimum": 1`. These properties from the Python definition show all of them:

```python
"start": {"type": "string", "format": "date-time"},
"attendees": {
    "type": "array",
    "items": {"type": "string", "format": "email"},
},
"recurrence": {
    "type": "object",
    "properties": {
        "frequency": {"enum": ["daily", "weekly", "monthly"]},
        "count": {"type": "integer", "minimum": 1},
    },
},
```